When someone closes their profile in a meditation-timer app, the Python backend merely deletes the saved token from its database. The developer wants the tie to the person's Claude account ended too.

With signing in with Claude (Claude Platform beta), that tie is a sign-in connection. The app ends it by sending the user's newest refresh token as `token` to the revocation endpoint, with its client ID and client authentication, here a client assertion:

```python
import os
from pathlib import Path

import httpx

assertion_file = Path(os.environ["CLIENT_ASSERTION_FILE"])

response = httpx.post(
    "https://auth.claude.com/v1/oauth/revoke",
    json={
        "token": os.environ["USER_REFRESH_TOKEN"],
        "client_id": "clid_01ABcDeFgHiJkLmNoPqRsTuV",
        "client_assertion_type": "urn:ietf:params:oauth:client-assertion-type:jwt-bearer",
        "client_assertion": assertion_file.read_text().strip(),
    },
    timeout=10,
)
if not response.is_success:
    try:
        error = response.json().get("error")
    except ValueError:
        error = None
    code = error if isinstance(error, str) else ""
    raise RuntimeError(f"Revoke failed: {response.status_code} {code}")
```

The failure branch reports just the status code and the `error` code, which keeps the response body out of logs. An unlink can't be undone.